**Teaching AI Fluency has two loops. Do I pick one to teach, or are they alternatives?**

They are not alternatives. Claude Academy's Teaching AI Fluency course treats them as nested systems that work together. The Delegation-Diligence loop is the strategic one: it sets the direction, and its decisions create a container for the work. The Description-Discernment loop is the tactical one: it fills that container with rich, iterative interaction between the student and the AI. The course's own exercise reflects this nesting, because instructors design their Description-Discernment lesson on the same scenario as the previous exercise and discuss with an AI partner the shift from one loop to the other.